**Who can reach a self-hosted Claude Managed Agents development server**

If another machine on the local network can connect to a self-hosted Claude Managed Agents server started with Docker Compose, the Docker Engine version may be the cause. The default binding is limited to the host's loopback address, so the server is normally called at `http://127.0.0.1:8400`, using plain HTTP. Some Docker Engine releases older than 28.3.3 nonetheless let local-network neighbors reach that published port, 8400.